Lucia teaches piano and knows what she wants in ordinary language: when someone asks about lessons, send a welcome text, wait a while, and follow up only if they have not booked. She does not want to assemble that step by step in GoHighLevel.

Workflow Builder for GoHighLevel, a plugin in the Claude marketplace, has a skill for this called design-automation. Its listing says the skill turns a plain description into a complete GoHighLevel workflow with a trigger (what starts it), waits, conditions and ready message texts. It then checks the workflow and saves it as a draft after approval. Lucia describes the sequence and approves the result. The saved workflow is still a draft at that point; the listing states that new workflows go live only after a separate yes.